A help desk lead at a manufacturer holds the Admin role in the company's Claude Enterprise organization. Engineers keep asking him to enable the mode where Claude runs several threads of work from one conversation. He finds the setting but can't change it.

This is expected. The engineers want the new version of Claude projects, which is in public beta. On Enterprise plans, Projects stays off during beta until an Owner, a Primary Owner, or a user whose custom role has Owner access turns it on. Admins and custom roles that can manage members can view the setting but can't change it.

His next step is to ask someone with one of those three kinds of access to turn on Project coordinator for the organization. Until that happens, Projects remains off.